If `/ship` in the Claude Code VS Code extension has stopped asking before its commit and push, check `/permissions` for an allow rule named `Ship` and delete it to bring the question back. Such a rule applies to one repository and is stored in your user settings. It's written when you pick **Allow, and don't ask again** on the `/ship` card, a choice that VS Code can offer with Claude Code v2.1.347 or later and that otherwise proceeds as **Allow** does.